`createDealReg`, `getAllDealRegs` and `getCampaigns` belong to the Deal Registration tag of the Zoom Commerce API, as inventoried by the partner-built Zoom plugin in anthropics/knowledge-work-plugins.

```
POST /commerce/deal_registration
GET /commerce/deal_registrations
GET /commerce/campaigns
```

`createDealReg` creates a new deal registration for a partner, and `getAllDealRegs` gets all of a partner's valid deal registrations. `getCampaigns` retrieves all valid Zoom Campaigns that a deal registration can be associated with.